After randomly setting aside ten eval cases to study, the developer of a Claude-powered invoice parser finds just one failure among them. One failure shows no pattern, and she is tempted to swap in the ugliest invoices she has.

Under the `/claude-api hillclimb` workflow of Claude's `claude-api` skill, those studied cases form the train set: the cases whose transcripts the analyzer, the step that proposes changes, reads each round. Train needs enough failures to show a pattern, from a handful to a couple dozen. The way to get them is to make train big enough while keeping the draw random, with no hand-picking of the worst cases. Before the first round, she redraws a larger random train set. The analyzer is still free to focus its reading on the failures inside that set.